**Q: Do I need a background job that renews MCP credentials for Claude Managed Agents? And where's the field that ties a credential to a particular server by name?**

Neither is how it works. MCP credentials stored in a vault (the Claude Managed Agents credential store, filled with `vaults.credentials.create()`) auto-refresh, so you don't write the renewal job.

The pairing is done by URL. The platform matches each MCP credential to the MCP server that has the same URL, so the thing to get right is that the URL on the credential agrees with the URL of the server declared on the agent. Every declared MCP server needs a credential of its own. Vault credentials are also write-only, which means you can't read a stored value back later.